**The same request, pasted every morning**

Every day over coffee, support engineer Marcus opens Claude Code and pastes an identical request: look through the Sentry tickets and say which are most urgent. The wording has not changed in weeks.

That repetition is the sign of a good fit for a Claude Code cloud scheduled task, a saved prompt that runs on Anthropic's infrastructure with a repository, any connectors it needs and a trigger. The test is simple: the same prompt on a recurring trigger. His daily Sentry scan passes it. So does a morning dependency audit, and so does a PR triager that fires when a new pull request comes in.

Marcus can set his up at claude.ai/code/routines or with `/schedule`. The feature, formerly called routines, is a research preview, and recurring schedules run at most hourly, which a daily scan satisfies.